**Runbook: recovering from `schema_enforcement_failed` with the Python tool runner**

*Scope.* This runbook covers services built on the Claude SDK tool runner, which is in beta, calling models later than Claude 5.5. On those models, the stop reason `schema_enforcement_failed` reports the rare response that doesn't match your schema.

1. **Confirm the SDK version.** Versions released before August 26, 2026 can run the tool calls of the failed turn, even a call that was never finished. Use the latest version, in which the runner normally skips those calls.
2. **Know how the failure surfaces.** The runner exits its loop at this stop reason, unless your code changed the messages during that turn. With a JSON output format, it can raise a parse error instead.
3. **Inspect the final message.** A loop that ended has not necessarily succeeded, so read the stop reason.
4. **Retry with a new runner** whose messages omit the failed turn.

```python
def start_runner():
    return client.beta.messages.tool_runner(
        model="claude-opus-5-6",
        max_tokens=1024,
        tools=[get_weather],
        messages=[{"role": "user", "content": "Is it raining in Dublin?"}],
    )

final_message = start_runner().until_done()
if final_message.stop_reason == "schema_enforcement_failed":
    final_message = start_runner().until_done()
```

In this code, `get_weather` is a tool defined with `@beta_tool`. The retry begins again from the original user message, which leaves the failed turn out.

5. **Account for message threads.** Where the message threads feature is available, the runner uses a thread by default. When output doesn't match its schema, some streams in a thread end with an API error, so streaming code should be prepared for that outcome too. Running the tool runner without a thread is also possible.